**Finding the trust key when inline MCP servers are skipped**

All the inline MCP servers in one agent file go missing together when that file sits in a project or `--add-dir` `.claude/agents/` directory whose folder you haven't trusted; Claude Code (v2.1.238 and later) skips each of them. To see which trust entry is involved, open the debug log. It contains the exact key for `~/.claude.json`, in this form:

```
projects["<path>"].hasTrustDialogAccepted
```